**Q: Oops, I ran `/clear` in Claude Code too early. I assume that conversation is out of reach now and `/rewind` can't go back past a clear?**

That assumption is out of date. Claude Code 2.1.191 added `/rewind` support for resuming a conversation from before `/clear` was run. On that version or a later one, running `/clear` no longer puts the earlier conversation beyond what `/rewind` can reach. To get back to the work you cleared, use this command:

```
/rewind
```

From there you can resume the conversation as it stood before the `/clear`.